**I'm modeling plugin marketplaces in our database. Which fields identify one, and can the name change?**

The name won't change: in the Claude Enterprise Plugins API, a marketplace's `name` is fixed for its lifetime. A `plugin_marketplace` object has an `id` prefixed `marketplace_`, and an `owner` with the same shape as the owner on a plugin, so one type can cover both. Its `source` is one of `manual`, `github`, `gitlab`, or `public_git`. This excerpt shows those fields:

```json
{
  "type": "plugin_marketplace",
  "id": "marketplace_01VbNcMxZaSdFgHjKlQwErTy",
  "name": "engineering-tools",
  "owner": { "type": "organization" },
  "source": "github"
}
```

The full object also includes synchronization fields, `default_installation_preference` and `created_at`.